**What the SDK browser toolset handles**

The SDK browser toolset, a class in beta in the Python and TypeScript SDKs, runs the loop for Claude's browser use tool along with whatever checks you configure. It needs a driver, the code that controls the actual browser. Two starting points exist: a driver supplied by a partner, or one you write in Python or TypeScript. Handling the `browser_toolset_20260801` tool calls yourself remains the alternative.